**What format is the rubric for a Claude Managed Agents outcome? JSON schema? YAML?**

Markdown. In Claude Managed Agents (beta, header `managed-agents-2026-04-01`), an outcome is the result a session works toward, and its rubric is a markdown document describing per-criterion scoring. The rubric is required, so an outcome can't be defined without one. A rubric for a discounted cash flow (DCF) model can use headings to group bulleted criteria:

```markdown
# DCF Model Rubric

## Revenue Projections
- Projects revenue for at least 5 years forward

## Discount Rate
- WACC is calculated with stated assumptions for cost of equity and cost of debt

## Output Quality
- All figures are in a single .xlsx file with clearly labeled sheets
```

Each bullet is one criterion for the grader to evaluate.